**What an identity provider takes over in Claude Enterprise**

An identity provider is the system through which a company manages its user accounts. When it provisions users or groups into a Claude Enterprise (claude.ai) organization, two parts of the Admin API become restricted.

The first is invitations. An organization whose identity provider provisions users automatically, by JIT or SCIM, cannot create invites with `POST /v1/organizations/invites`.

The second is groups. Each group carries a `source_type` that records its origin. The value `"direct"` marks a group that the enterprise made itself, either in claude.ai organization settings or through the Admin API, and such a group works with every group endpoint. The value `"scim"` marks a group that the identity provider provisioned. The provider owns it, so the API allows reading only. An attempt to rename it, delete it or alter its membership returns 400.

Both kinds come back from `GET /v1/organizations/rbac_groups`, which requires an Enterprise Admin API key with the `read:rbac_groups` scope, or with the read-only `read:org_audit` scope. The Python SDK places this call in the beta namespace:

```python
client = anthropic.Anthropic()

groups = client.beta.organization.rbac_groups.list(limit=20)

for group in groups:
    owner = "identity provider" if group.source_type == "scim" else "enterprise"
    print(f"{group.name} ({group.id}) is owned by the {owner}")
```

In the JSON response, the groups sit in `data`, next to `has_more` and `next_page`. A group object has `type: "rbac_group"`, an `id` with the `rbac_group_` prefix, a `name`, the `source_type`, a `role_ids` array of `rbac_role_`-prefixed IDs, and the timestamps `created_at` and `updated_at`.